`structuredContent` is the structured output field of a Model Context Protocol (MCP) tool result. Under SEP-2106 (created 2026-01-06, status Final), it accepts any valid JSON value that conforms to the tool's `outputSchema`, the JSON Schema describing that tool's output. The allowed values include:

- Objects: `{ "key": "value" }`
- Arrays: `[1, 2, 3]` or `[{ "id": "abc" }, { "id": "xyz" }]`
- Primitives: `"string"`, `42`, `true`, `null`

Clients written before the SEP may reject anything other than an object. For that reason, a server using array or primitive `structuredContent` MUST also emit a `TextContent` block containing the serialized JSON.